**Four severity levels and six fields per finding**

`critical`, `high`, `medium` and `low` are the only severity values a finding may carry in the JSON report of the vulnerability detection agent, a Python Claude Agent SDK tutorial that the Claude Cookbook published on April 22, 2026. Null is not accepted there:

```python
"severity": {"type": "string", "enum": ["critical", "high", "medium", "low"]},
```

Alongside `severity`, each finding must include `id`, `category`, `file`, `description` and `recommendation`, any of which may be a string or null. The findings sit in an array under the mandatory top-level key `findings`. The Python dictionary that encodes these rules is `REPORT_SCHEMA`.